California follows the general rule on UCC § 2-207 and on consideration under Restatement § 71, yet it has its own statute of frauds carve-outs and consumer contract rules. All of these fall under Contracts, so a single label declaring that California does not diverge on the subject would conceal the rules where it does. This is the illustration that `bar-prep-questions`, a Law Student plugin skill in Anthropic's claude-for-legal repository, gives for tagging bar questions per rule instead of per subject.